**"inference_data_privacy isn't a valid field" when attaching a bucket**

*Attaching my bucket to a workspace via the Admin API says `inference_data_privacy` isn't a valid field. Did I misspell it, or was it renamed?*

Check your headers first. The attach and detach requests for External Storage, the Admin API's customer-owned storage for Enterprise Frontier Safeguards (in beta), report that `inference_data_privacy` isn't a valid field when the beta header is missing. Add the header and resend, and confirm that your organization has access to Enterprise Frontier Safeguards. Should the same message come back when you have both that access and the beta header, contact your Anthropic account team.